**"Build an async tool loop": languages, parts and the URL parameter**

"Build an async tool loop" is a Claude docs tutorial with a program for async tools on the Messages API. The program exists in Python, TypeScript, C#, Go, Java, PHP, Ruby and Rust. It comes in five parts, which go into a single file in order. For a language other than Python, add `?sdk_languages=<name>` to the tutorial's URL, where `<name>` is `typescript`, `csharp`, `go`, `java`, `php`, `ruby` or `rust`.